Dmitri maintains a service that sorts incoming apartment repair requests into categories. On his previous model he switched reasoning off for this simple job, and he wants to do the same after upgrading.

Claude Opus 5.5 does not allow that. It has always-on adaptive thinking, and Anthropic states that thinking can't be turned off. The instruction for developers has two parts: omit the `thinking` field from the request, and set depth with `effort`. Here `thinking` is the request field Dmitri had been using as a switch, and `effort` is the parameter that controls how deep the thinking goes. His migration therefore means deleting the `thinking` field from his requests and choosing an `effort` setting suited to the sorting task. On Claude Opus 5.5, the depth of thinking is adjustable while its presence is fixed.